A forward proxy that doesn't intercept TLS takes three steps to use with an MCP tunnel in Claude Enterprise. First, set the forward proxy's address for the tunnel stack. Second, configure the forward proxy. Third, continue the deployment. Those are the only steps in this case, so building images that trust the forward proxy's certificate authority is not part of the work.